A regional sales manager has just received a year of order records and understands what the columns hold, but she has no idea which question to ask first. The `/explore-data` skill, part of the data analyst plugin in Anthropic's knowledge-work-plugins GitHub repository, addresses this in its final workflow step. After profiling the table, Claude is told to suggest 3-5 specific analyses the user could run next. The skill gives five example patterns, with brackets standing for real columns:

- "Trend analysis on [metric] by [time_column] grouped by [dimension]"
- "Distribution deep-dive on [skewed_column] to understand outliers"
- "Data quality investigation on [problematic_column]"
- "Correlation analysis between [metric_a] and [metric_b]"
- "Cohort analysis using [date_column] and [status_column]"

A metric is a quantitative column such as revenue, and a dimension is a categorical one such as region. She runs `/explore-data <table_name or file>` to get the list.